Priyanka runs a two-person company that sells recipe-costing software. She has just finished the last step of the form to get her remote server listed for Claude users, and she wonders whether she must now wait for someone at Anthropic to read everything by hand.

By default, approval follows an automatic scan. When a connector, meaning a remote MCP server or an MCP App, is submitted to the Connectors Directory through the developer portal at claude.ai/directory/manage, Anthropic scans it automatically for policy compliance and, by default, approves it as a Community connector. Community is one of the directory's listing labels, and Verified is another. Some submissions also get a review from a person, so Priyanka should watch her submission's status in the portal. Approval doesn't list the connector by itself: she still selects **Publish** on its page in the portal.